**Daily usage by chat project, connector or skill on the Claude Platform**

For one day's usage broken down by skill, the Claude Platform Organization API offers `GET /v1/organizations/analytics/skills`, named Get Skill Usage. The same kind of daily breakdown by connector comes from `GET /v1/organizations/analytics/connectors`, named Get Connector Usage. Activity per chat project for a given day is at `GET /v1/organizations/analytics/apps/chat/projects`, which is Get Chat Project Usage. Results from all three are paged with cursor-based pagination.